Furniture spec sheets are dotted with inch marks, as in a 24" shelf. A catalogue tool has Claude Opus 5.6 write them through `write_file` with eager input streaming, under which the server does not validate tool input. One call arrives with an argument missing and no exception.

An unescaped inner quote in streamed tool JSON can make the Anthropic Python SDK's tolerant parser return a silently truncated or mistyped input. Check types before running the tool. On failure, skip it and return an error result:

```python
for block in tool_uses:
    args = block.input
    if not (isinstance(args, dict) and isinstance(args.get("path"), str)
            and isinstance(args.get("contents"), str)):
        tool_results.append({"type": "tool_result", "tool_use_id": block.id, "is_error": True,
                             "content": json.dumps({"INVALID_JSON": json.dumps(args)})})
        continue
```

`tool_uses` holds the response's `tool_use` blocks. The `INVALID_JSON` content returns the parsed input to Claude, marked as an error. A well-typed `path` still needs confining to the project root.